Other directories on a host may also be called `data`, so the credential deletion command for a Claude Enterprise MCP tunnel on Docker Compose spells out the complete path. Once the tunnel has been archived, run it for each Docker Compose install, substituting that install's location:

```bash
sudo rm -r /path/to/mcp-tunnel/data
```

The target is the install's `data/` directory, and removing it deletes the stored credentials.